**Q: My Zoom OAuth redirect points at localhost and nothing is listening there yet. I think I can still grab the code even though the page fails to load. Right?**

Yes. The OAuth setup guide in the partner-built Zoom plugin (Anthropic's knowledge-work-plugins repository) offers this for development when you have no redirect endpoint, with a URL such as:

```text
http://localhost:3000/oauth/zoom/callback
```

The browser may show a failed page load, but the `code` and `state` values are still in its URL. Copy them and paste them into Claude or your terminal flow to continue the token exchange manually. No tunnel or third-party capture service is involved, and the authorization code stays on your machine. In return, you copy and paste every time, and there is no automatic code exchange or refresh flow.